# Worked example: setting up a shared drive with the Google Drive API v3

A team wants a shared drive, a small file uploaded and a colleague given edit access. The calls follow the google-drive-api skill in Anthropic's claude-tag-plugins repository.

**Check what exists.** `GET /drives` returns the shared drives the user belongs to and takes `pageSize`, `pageToken`, `q` and `useDomainAdminAccess`.

**Create the drive.** `POST /drives` takes the body `{"name": "..."}`. The client must generate a `requestId` and send it as a query param, which makes the call idempotent.

**Upload.** The file is 2 MB and needs metadata such as a name, so `multipart` fits: up to 5 MB, with JSON metadata as part 1 and content as part 2, sent as `multipart/related` or `-F` form parts to `https://www.googleapis.com/upload/drive/v3/files`. The `media` mode shares the 5 MB cap but carries no metadata, just a raw body sent by `POST` or `PATCH` with the file's `Content-Type`. A file over 5 MB, or a case where network reliability matters, would call for `resumable`.

**List the drive.** `files.list` inside a shared drive needs `driveId`, `corpora=drive`, `includeItemsFromAllDrives=true` and `supportsAllDrives=true`. Per-file get, update, copy, delete and download calls need `supportsAllDrives=true`; `files.export` does not take it.

**Share.** `POST /files/{fileId}/permissions` with `type`, `role` and `emailAddress` (or `domain`) grants access. Its params include `supportsAllDrives`, `sendNotificationEmail` and `emailMessage`. Later, `PATCH /files/{fileId}/permissions/{permissionId}` with `{role}` changes the role and `DELETE` revokes it.

**Maintain.** On `/drives/{driveId}`, `GET` reads the drive, `PATCH` renames or restricts it and `DELETE` removes it. `POST /drives/{driveId}/hide` takes it out of the user's default view, and `/unhide` restores it.